**Post-incident review: a C# release built on the wrong AWS package**

**Summary.** A ticket read "move the Claude integration to AWS". The developer added `Anthropic.Aws` and wrote the integration against `AnthropicAwsClient`. The team had meant Amazon Bedrock's `InvokeModel` API, so the work was redone and the release slipped.

**Root cause.** The Anthropic C# SDK treats Claude Platform on AWS and Amazon Bedrock as two platforms, each shipped in a NuGet package of its own.

- `Anthropic.Aws` is for Claude Platform on AWS. Its client, `AnthropicAwsClient`, is available in beta. You give it a workspace by setting `WorkspaceId` on the client or by setting the `ANTHROPIC_AWS_WORKSPACE_ID` environment variable.
- `Anthropic.Bedrock` is for Amazon Bedrock.

**A second choice the ticket skipped.** Naming Bedrock isn't enough either, because the client depends on the endpoint. `bedrock-runtime`, the `InvokeModel` API, is reached with `AnthropicBedrockClient`. `bedrock-mantle` is reached with `AnthropicBedrockMantleClient`, which can be handed a `MantleAwsClientOptions` config object but doesn't need one.

**Fix.** The project now references `Anthropic.Bedrock` and uses `AnthropicBedrockClient`. That client accepts either explicit credentials or `AnthropicBedrockCredentialsHelper.FromEnv()`, and we chose the helper. It matches the style of our Microsoft Foundry build, where `AnthropicFoundryClient` from `Anthropic.Foundry` receives `DefaultAnthropicFoundryCredentials.FromEnv()` and could equally take explicit credentials.

**Action items.**

1. Tickets state the platform by its full name, either Claude Platform on AWS or Amazon Bedrock.
2. Bedrock tickets also state the endpoint, `bedrock-mantle` or `bedrock-runtime`.
3. Reviewers compare the package and client class in the pull request with the ticket.